The competitive brief generated by the competitive-brief skill, part of the marketing plugin in Anthropic's knowledge-work-plugins repository, follows a numbered structure. It opens with an executive summary and competitor profiles. Five further parts come after those two: 3. Messaging Comparison Matrix, 4. Content Gap Analysis, 5. Opportunities, 6. Threats and 7. Recommended Actions. Users request the brief with the `/competitive-brief` command or by asking for a competitive analysis.